**Where to read usage during a Claude Managed Agents session**

Developers who want to log or total what an agent run consumes can get that information from the events their client already receives. Claude Managed Agents reports usage for a session, meaning one run of an agent, on a particular event type. While looping over the event stream, pick out the `span.model_request_end` events, since usage lands there.